A leading ✘, ⚠ or ✔ marks errors, warnings and confirmations in many Claude Code dialogs, though not necessarily every one. Settings that have only two states are shown with the words `on` / `off` when viewed in `/memory`, `/config` or the setup for auto mode. Both conventions arrived in Claude Code version 2.1.326.